Kenji builds a dashboard for an events agency that should update when something happens in Zoom. He is unsure whether Zoom should call his server each time or whether he needs a faster, always-open channel.

The Query Routing Playbook in the partner-built Zoom plugin for Claude (a reference file of the `zoom-general` skill, in Anthropic's knowledge-work-plugins repository) has a route for each option. Receiving event callbacks via HTTP goes to `zoom-webhooks`, for "Event lifecycle notifications". Needing a lower-latency event stream goes to `zoom-websockets`, for "Persistent real-time event transport".

Latency, the delay before an event arrives, decides between them. When routing confidence is low, one question the playbook suggests is: "Is webhook latency acceptable, or do you require persistent low-latency events?" Kenji's answer points to `zoom-webhooks` in the first case and `zoom-websockets` in the second.